**Briefing for reviewing attorneys: what a stakeholder summary should avoid**

Outputs of the commercial-legal plugin in Anthropic's claude-for-legal GitHub repository are drafts for attorney review. Its stakeholder-summary skill, which condenses a contract review memo for a business reader, sets rules against five faults that a reviewer can look for.

**A mismatched voice.** The summary must carry through the playbook that the memo was run against. Sales-side summaries say "here's what we're selling and what we're on the hook for," while purchasing-side ones say "here's what we're getting and what we agreed to give up." The side should be noted at the top of the memo, and Claude is told to ask the lawyer before summarizing if it is not obvious.

**A clipped quotation.** Clauses are quoted as full conditional sentences. Shortening "Except as expressly provided in the Order Form, renewal of promotional or one-time priced subscriptions resets to list price" to "renewal resets to list price" loses the condition and misstates the term.

**An unfair paraphrase.** Where the whole sentence will not fit, paraphrase replaces truncation. The skill rejects "renewal resets to list" because it turns the exception into the rule, and accepts "For promotional pricing, renewal resets to list".

**Overgrowth.** The action checklist stops at three items; wanting a fourth is taken as a sign that the first three are too loose. A close that needs a third paragraph gets folded into the checklist. Text beyond the under-200-word limit is detail that the stakeholder can find in the memo.

**A header that protects nothing.** When the destination looks to be outside the privilege circle (the recipients among whom protection holds), Claude should flag this and offer a privileged version for legal only, a sanitized version for the broader channel, or both. It should not silently add a privileged header and help paste the summary there.